`sandbox.filesystem.allowRead` in a computer's Claude Code managed settings persists while a developer is signed in to an Enterprise Admin Console organization. Sandboxed commands can read the paths on that list even if the console's settings deny them. Linux adds another case: if the console's `sandbox.filesystem.denyRead` names the folder of an `Edit` allow rule on the computer, or a folder that contains it, sandboxed commands can still read that folder.